"What if cost mattered more?" A program manager expects that question in next week's design review of two gearbox layouts, and she wants the answer ready before anyone asks.

The trade-study-report skill, part of the Claude for Manufacturing plugin, answers it in Step 4, the sensitivity analysis. This is a check on how the ranking of design options responds when the criterion weights change. The skill's instruction to Claude is "Always. Never optional." Claude varies the weights across a plausible range and reports three things: where the winner flips, which criterion the decision actually rests on, and which options win under which weighting regimes. It reads `reference/sensitivity-analysis.md` for this step, before the ranking is presented as final. The finding then goes into the decision memo as well.